A tool's documentation can state the exact shape of its result, field by field. In the mcp-builder skill's Python MCP Server Implementation Guide, the sample `search_users` docstring does so with lines such as these:

```
"total": int,           # Total number of matches found
"count": int,           # Number of results in this response
"offset": int,          # Current pagination offset
```

The success schema continues with a `users` list holding `id`, `name`, `email` and an optional `team`. Error responses take the form `"Error: <error message>"` or `"No users found matching '<query>'"`. All of this falls under Returns. Its counterpart for input, covering each field's type and any examples, range and default, is Args.